**Checkbox and radio values in `fill_form`**

`fill_form` is the action that the `/pdf-viewer:fill-form` command, part of Anthropic's PDF Viewer plugin, uses to write values into PDF form fields. It is called through the `interact` tool with a list of this shape:

```
fields: [{name, value}, ...]
```

For checkboxes and radio buttons, the command's notes say that the value is `true`/`false` or the option string.